**Q: We use Claude Platform on AWS. How do I fetch our organization's rate limits there? The bearer-token example for api.anthropic.com doesn't match our setup.**

On Claude Platform on AWS, the path is still `/v1/organizations/rate_limits`, but the host is the regional `aws-external-anthropic.$AWS_REGION.api.aws`, and the request is signed with AWS SigV4 through curl's `--aws-sigv4` option:

```bash
curl https://aws-external-anthropic.$AWS_REGION.api.aws/v1/organizations/rate_limits \
    -H 'anthropic-version: 2026-10-21' \
    --aws-sigv4 "aws:amz:$AWS_REGION:aws-external-anthropic" \
    --user "$AWS_ACCESS_KEY_ID:$AWS_SECRET_ACCESS_KEY" \
    -H "x-amz-security-token: $AWS_SESSION_TOKEN" \
    -H "anthropic-workspace-id: $ANTHROPIC_AWS_WORKSPACE_ID"
```

The access key ID and secret go to `--user`, the session token goes in the `x-amz-security-token` header, and the workspace ID goes in `anthropic-workspace-id`. `AWS_REGION` appears in both the hostname and the signing string. The call lists your organization's Messages API rate limits.